Halfway through translating a 400-page equipment manual, an agent at a localization agency went quiet because it had reached the spending ceiling set for the job. The developer's first plan was to start a fresh job and feed it the remaining chapters by hand.

That isn't necessary with Claude Managed Agents (beta). A session that was created with a budget accepts two budget updates, and either one automatically resumes work that paused at the cap. The first replaces the cap with a new `max_list_cost`, an amount in cents, so "500" means $5. The new cap must be strictly greater than the list cost the session has consumed so far. The second removes the budget by passing `"budget": null`. Removal can't be undone, since a session without a budget can't be given one. An agency that still wants a ceiling on the manual should replace the cap.